**Onboarding letter: maintaining the time markers in our agent loop**

Welcome aboard. You are inheriting the code that makes our Claude API agents aware of time. It follows a technique Anthropic measured on Claude Opus 5.5, and it consists of two additions to `user` messages. The system prompt is never edited.

The first addition is a fixed sentence: "Time matters here: do not spend time that can be avoided, and the earlier a correct result is obtained, the better." In an agent's first `user` message it closes the task, after a blank line. When a lead agent starts a helper agent, the helper's brief ends with it too.

The second is the clock, a stamp in whole seconds. Our Python helpers build it:

```python
def stamp(seconds):
    return f"[elapsed {int(seconds)}s]"   # for example [elapsed 252s]

def with_stamp(tool_result_text, seconds):
    return tool_result_text + "\n\n" + stamp(seconds)
```

Every request gets a fresh stamp at the end of its newest `user` message, including request one. On that opening request, the output of `stamp` is a text block of its own after the task. When the message carries tool results, apply `with_stamp` to the last result only. Please never delete or rewrite an old stamp: leaving them alone is what lets the cached prefix match on the following request. A lead and all its helpers read one shared clock.

If you compare our logs with Anthropic's numbers, know two details of its measured runs, which used this wording and format. Their clock began at the first token of the first response instead of at the start of the task. And in team runs, a helper's report came to the lead as a separate message after the clock, outside the last tool result.